`GetEnvironment` and `ProcessEnvironmentWork` split the environment work-item routes on Claude Platform on AWS between them. Both are AWS IAM actions with the prefix `aws-external-anthropic`. `GetEnvironment` authorizes the environment itself and three work reads:

```text
GET /v1/environments/{id}
GET /v1/environments/{id}/work
GET /v1/environments/{id}/work/{work_id}
GET /v1/environments/{id}/work/stats
```

`ProcessEnvironmentWork` authorizes polling and all the work-item POST routes:

```text
GET  /v1/environments/{id}/work/poll
POST /v1/environments/{id}/work/{work_id}
POST /v1/environments/{id}/work/{work_id}/ack
POST /v1/environments/{id}/work/{work_id}/heartbeat
POST /v1/environments/{id}/work/{work_id}/stop
```